For exploring namespaces, entities, dimensions and schemas in portfolio data from Claude, there is a group of eight tools. The namespace pair is `namespaces_list` and `namespaces_list_relationships`, and the entity pair is `entities_list` and `entities_list_related`. Dimensions have `dimensions_list`, schemas have `schema_groups_list` and `schema_list_properties`, and discovery has `discovery_search_properties`. All eight belong to the Lumonic plugin in the Claude marketplace.